**`--kill-session-after-min`**

`--kill-session-after-min` limits each session on a Claude Code self-hosted runner to the given number of minutes. It serves as a backstop for sessions that don't count as idle, so choose a value above your longest expected session. The `spawn-runner` hook, which starts on-demand runners, should pass it to every runner:

```bash
--kill-session-after-min 480
```

Self-hosted environments are in public beta on Team and Enterprise plans.